Coefficient SuperAgent, a data agent in the Claude marketplace, connects only to the systems that a company's admin approves. Its listing names seven examples of such systems: Salesforce, HubSpot, NetSuite, QuickBooks, Snowflake, Databricks and Tableau. The listing introduces these names with "such as" and places the admin approval rule under the heading "Enterprise ready."